A 90-day look at one customer's traffic takes two steps in the Claude Console: find the customer's profile in the list, then click it and choose among windows of 7, 28 and 90 days. The list itself always reports the last 28 days, with request counts, token counts and your own spend per profile. This is the User profiles page (platform.claude.com/customers/user-profiles), used with Claude Platform OAuth linked billing, which is in beta. An OAuth app's **Overview** tab is a second place that names its linked customers.